An online-course platform times its Claude responses with a stopwatch script to guess whether repeated lecture transcripts are being reused. Guessing is unnecessary, because the Claude Messages API reports prompt caching activity in three fields of the response's `usage` object:

- `cache_creation_input_tokens`: tokens written to the cache for a new entry
- `cache_read_input_tokens`: tokens retrieved from the cache for this request
- `input_tokens`: tokens after the last cache breakpoint

With the Python SDK:

```python
client = anthropic.Anthropic()

response = client.messages.create(
    model="claude-opus-5-6",
    max_tokens=1024,
    cache_control={"type": "ephemeral"},
    system=lecture_transcript,
    messages=[{"role": "user", "content": "Summarize week three."}],
)
print(response.usage.model_dump_json())
```

If the platform streams answers to students, the same three fields arrive in the `message_start` event. Logging them for each request shows how well the cache is performing.